`aws-external-anthropic:CreateBatchInference` governs only the submission of new batches on Claude Platform on AWS, so denying it is an incomplete lockdown. Four more IAM actions handle reading, listing, canceling and deleting batches. All four should be denied as well when a workspace must never hold batches, which produces a five-action statement:

```json
{
  "Effect": "Deny",
  "Action": [
    "aws-external-anthropic:CreateBatchInference",
    "aws-external-anthropic:GetBatchInference",
    "aws-external-anthropic:ListBatchInferences",
    "aws-external-anthropic:CancelBatchInference",
    "aws-external-anthropic:DeleteBatchInference"
  ],
  "Resource": "arn:aws:aws-external-anthropic:us-west-2:123456789012:workspace/wrkspc_01AbCdEf23GhIj"
}
```